**Our services run on several different Claude models, and I'm planning next year's upgrade work. Do I have to open each model's page to see how long it stays around?**

No, one page gathers that. The Claude Platform "Model deprecations" page, at https://platform.claude.com/docs/en/about-claude/model-deprecations, gives the lifecycle status and retirement commitments for every Claude model.

Claude Opus 4.8 shows what those two items look like. Its status is "Active (legacy)," and its retirement is set for no sooner than May 28, 2027. That date is the earliest possible retirement, not a fixed shutdown day. Claude Opus 4.8 is still available, though Anthropic suggests considering a migration to Claude Opus 5.6, the current Opus model. Check your other models against the deprecations page to build the schedule.